Chloe's team upgraded the Anthropic Python SDK, yet the user profile responses in their admin tool don't line up with the types her editor shows. Searching the codebase, she finds a shared helper written earlier in the year that attaches `user-profiles-2026-09-04` as a beta value to every profile call.

That helper explains the mismatch. As of version 2.18.0 (2026-12-07), passing `user-profiles-2026-08-18` or `user-profiles-2026-09-04` to the beta user profiles resource returned that older format, which the SDK's types do not describe. The same release stopped sending a beta value by default for this resource and gave it the fields of the generally available resource, plus `policy_attestations`.

Chloe removes the older value from the helper so that responses match the types. Only the calls that read or write `policy_attestations` get a beta value, `platform-efs-attestation-2026-11-05`.